The dcf-model skill in Anthropic's financial-services repository has Claude give each scenario of a discounted cash flow (DCF) model, Bear, Base and Bull, its own assumption block. A block runs horizontally across the projection years and includes a section header, a column header row of years (FY1, FY2, etc.) and data rows. The assumptions covered are Revenue Growth %, EBIT Margin %, Tax Rate %, D&A % of Revenue, CapEx % of Revenue, NWC Change % of ΔRevenue, Terminal Growth Rate and WACC (weighted average cost of capital).